Before a hackathon, Oyelaran is checking what permissions his team's Zoom app must have. The app will look up meeting details and later stream live audio to a transcription bot, and he wonders whether one permission covers both.

It may not. The Zoom plugin for Claude's guide on retrieving meetings and subscribing to events lists separate authorization requirements for each pattern. For the REST API, which fetches the meeting details, either OAuth scope works: `meeting:read:admin` or `meeting:read`. For RTMS, the real-time media pattern used by transcription and recording bots, the guide is stricter. It requires `meeting:read:admin` plus an RTMS-enabled account.

So if Oyelaran requests only `meeting:read`, the lookup is covered but RTMS is not. The AI transcription chain `zoom-rest-api` → `rtms` uses both patterns, which means he needs `meeting:read:admin` and must confirm that the Zoom account has RTMS enabled.